**Why a transcript write can't land on a taken name**

S3 turns away a transcript write whose object name is already in use in a customer-held bucket for Claude Platform's Enterprise Frontier Safeguards (EFS). The Amazon S3 Terraform file arranges this by requiring `If-None-Match` on the role's `s3:PutObject` calls:

```hcl
Null = { "s3:if-none-match" = "false" }
```

The same statement demands `aws:kms` server-side encryption with the bucket's KMS key identified by full ARN, and applies to `transcripts/*` when `aws:SourceIdentity` is `anthropic-efs-transcripts`. It is `TranscriptsWritesNamingTheKey`, found in the transcripts role's policy, `anthropic-efs-transcripts-<bucket_name>`.